The chief operating officer of a regional bank has been asked by the board how the bank would go from having no AI agents to running them across the business. She wants a sequence of stages she can put on one slide.

Chapter 6 of Anthropic's financial services guide to building autonomous AI agents gives her one. It lays out a three-phase implementation roadmap for deploying Claude-powered agents on AWS within financial institutions. Phase 1 is to prove value with a pilot. Phase 2 is to expand strategically. Phase 3 is to scale across the enterprise.

The guide also names what her plan has to cover. It says that implementing autonomous agents in financial services requires careful planning that addresses regulatory requirements, risk management and operational resilience.